In NextAuth.js v4, replacing the library's token request with your own switches off checks that Sign in with Claude (beta) depends on. The library then skips Step 2, which verifies `state` and `iss` on the callback, and Step 4, which validates the ID token, including its signature. Other authentication libraries might do the same when you swap out their token request. Whenever a library skips these checks, write them into your app's own code.